**Q: We moved our Claude Managed Agents approval flow from streaming to webhooks. The reviewer clicks approve; how does the idle session hear about it? Is there a different call now?**

The call is unchanged. Whether your server learned of the work from a stream or a webhook, it answers by sending a `user.custom_tool_result` event whose `custom_tool_use_id` is the ID of the agent's pending `agent.custom_tool_use` event. With the Anthropic Python SDK, called from your review UI once the human decides:

```python
import json

def submit_review(session_id: str, custom_tool_use_id: str, decision: str):
    client.beta.sessions.events.send(
        session_id=session_id,
        events=[{
            "type": "user.custom_tool_result",
            "custom_tool_use_id": custom_tool_use_id,
            "content": [{"type": "text",
                         "text": json.dumps({"human_decision": decision})}],
        }],
    )
```

The decision travels as JSON inside a text block, and the session stays idle until it arrives.